Creating Zoom accounts for new users from an HR system can run as a once-a-day job:

```javascript
cron.schedule('0 0 * * *', async () => {
  const token = await getZoomToken();
  
  const newUsers = await getNewUsersFromHR();
```

The job then loops over those users and sends a POST to `https://api.zoom.us/v2/users` for each one, authorized with a Bearer token. Every request body sets `action: 'create'` and includes a `user_info` object holding `email`, `type: 1`, `first_name` and `last_name`. This is the automated user provisioning example in "Backend Automation with Server-to-Server OAuth", from the Zoom plugin for Claude.